**Search the tracker, but don't edit it**

At a software company, account managers want Claude to look up issues in the engineering tracker. The administrator, Yuki, has refused so far, believing that access to the tracker's connector would also let them create and close issues.

A Claude Enterprise custom role can grant a single tool on a connector without granting the whole connector. On the role's Connectors tab, Yuki sets the tracker connector to "Custom," sets the search tool to "Always allow" or "Needs approval," and leaves the remaining tools "Blocked." Members then see the connector in their connector menu, since it has a granted tool, while blocked tools are grayed out in connector settings. The organization-wide tool policy still caps the grant, and another role held by the same member could grant more, because the most permissive grant wins.